An engineering manager has asked her team whether the simpler support agent is cheaper to run, and she wants the answer in dollars for each customer task.

Her team is working through the support-desk example in Anthropic's single-agent-loop-kit GitHub repository, which concerns a made-up retailer called Tamberwick Home. The runbook there compares two eval runs: `baseline`, the original router with six subagents, and `single`, the same agent rebuilt as one loop. The comparison step is:

```bash
python3 ../../skill/scripts/compare.py .claude/hillclimb/support-desk baseline single
```

To see cost per task, the runbook says to add `--price-in` and `--price-out`. Both are given in dollars per million tokens for the model being used. The team supplies those figures themselves; the runbook notes that prices differ by model, which is why its token estimates for eval runs are not turned into money.